A benefits case ended in May, and the student who ran it is unsure whether it belongs with the files passing to next term's students. It does not. The `/semester-handoff` skill in the legal-clinic plugin of Anthropic's claude-for-legal repository does not close cases, because a handoff is for cases moving to the next cohort. A case closing at semester end should instead get a final internal status memo for the file and be marked closed in the handoff document. The student produces that memo with the status skill:

```
/legal-clinic:status internal
```

The status skill supports three audiences, `client | internal | court`, and `internal` is the one for this memo. The case-closing memo gets professor sign-off before the case is marked closed.